`defer_loading` is a toolset setting worth considering when the beta MCP connector exposes a large tool set, meaning dozens of tools across several Model Context Protocol (MCP) servers. Enabled together with the Tool search tool, it results in only the relevant tools being surfaced for each query. In a Messages API request it can be set for one server through `default_config` on that server's `mcp_toolset` entry in `tools`:

```json
{
  "type": "mcp_toolset",
  "mcp_server_name": "mcp-server-2",
  "default_config": { "defer_loading": true }
}
```